**Q: I've already shipped a working MCP server that connects Claude to our service. What would a skill add on top of that?**

It adds knowledge of how to use the server. Anthropic's "Complete Guide to Building Skills for Claude" tells MCP builders that if they already have a working MCP server, "you've done the hard part." Skills, which are folders of instructions for Claude, are described as the knowledge layer on top of that server. A skill captures the workflows and best practices that you as the builder already know, so that Claude can apply them consistently. The server supplies the connection to your service, and the skill writes down your know-how about working with it.